**`served_version_id`: rolling a plugin back or forward**

`served_version_id` identifies the version of a Claude Enterprise plugin that members are served. For an organization-owned plugin, the Plugins API lets you change it with this endpoint, which accepts an Enterprise Admin API key holding the `write:plugins` scope:

```
POST /v1/organizations/plugins/{plugin_id}
```

Setting the field to an earlier version rolls the plugin back. Setting it to a later version rolls it forward through the same request. Choosing a version this way also pins the plugin, and a pin cannot be undone.